A marketing agency is closing a subsidiary and needs to detach its Slack workspace from Claude. The developer tries in claude.ai and is refused. She then looks for a way to script it with the Claude Tag API (beta, Claude Enterprise organizations only) and finds nothing.

The refusal comes from Claude Tag read-only mode, an organization setting that limits manual changes in claude.ai and Slack. Some changes it refuses have no API endpoint either, and disconnecting a workspace is one of them. The steps in claude.ai are:

1. An organization owner turns off **API / Terraform read-only mode** on the **Advanced** tab of Claude Tag's **Slack** page.
2. The workspace is disconnected.
3. An owner turns the mode back on.

Between the first and last steps the mode refuses nothing, so other manual changes can go through during that window too.